# Forum thread: "My Skill has no scripts, so what checks the draft?"

**Question.** I maintain an Agent Skill (the `SKILL.md` instructions that Claude loads for a task) for writing help-center articles. It contains no code. People recommend feedback loops, but I have nothing to execute.

**Answer.** A feedback loop means checking the work, fixing the problems found, and checking again until the result is clean. The pattern raises output quality considerably, and the checker can be a reference document. Put your rules in a file such as `STYLE_GUIDE.md`. Claude performs the validation itself by reading that file and comparing the draft with it.

Here is an example process for a code-free Skill:

```markdown
## Content review process

1. Draft your content following the guidelines in STYLE_GUIDE.md
2. Review against the checklist:
   - Check terminology consistency
   - Verify examples follow the standard format
   - Confirm all required sections are present
3. If issues found:
   - Note each issue with specific section reference
   - Revise the content
   - Review the checklist again
4. Only proceed when all requirements are met
5. Finalize and save the document
```

Step 3 sends Claude back to the checklist, and step 4 holds off saving until every requirement passes.

**Follow-up.** The checklist tests terminology in my articles. Does wording matter in the Skill's own text?

**Answer.** It does. Pick one term per concept and keep it throughout, because consistency helps Claude parse and follow instructions. Write "field" every time instead of drifting to "box," "element" or "control." Stay with "extract" instead of "pull," "get" or "retrieve." Once you have written "API endpoint," avoid switching to "URL," "API route" or "path."